**Managed Agents: can it work with my files? Do I have to add caching myself?**

Claude Managed Agents, now in beta, reads files that you upload, so it can work with your documents. Prompt caching is built in, and so is compaction. Caching is what saves time and money on a system prompt or documents that every request repeats.

Beyond files, caching and compaction, Claude Managed Agents runs the agent loop and tools for you. It is one of two ways to build with Claude. The other is the Messages API, where you write each request and any agent loop yourself. The Claude Academy course on giving Claude the right context uses the Messages API for its lessons.